**I saved a signed checkpoint from our Access Transparency log last month. How do I check that today's log still builds on it?**

Request a consistency proof from the Compliance API: `GET /v1/compliance/transparency_log/consistency?from={size}`. The endpoint belongs to the Access Transparency transparency log, which is in beta. A checkpoint is a signed statement that commits to every log entry so far, and the proof you get back shows that the newest checkpoint extends the older one you kept.

Set `from` to the tree size of your saved checkpoint. It is a required integer. The endpoint also accepts `organization_id`, an optional string parameter.